**A gaming café's seat-booking tool collides with desktop control**

An esports café's assistant already has a custom tool that reserves a gaming PC for a customer, and someone named that tool `computer`. Now the owner wants Claude to operate the café's till software by mouse and keyboard as well.

Claude's computer use toolset covers the till, but a `computer_toolset_20260801` entry can't share a request with another tool named `computer`. Rename the booking tool, for example to `reserve_seat`, and both can be declared in `tools`.

A second restriction applies to versions: one request can't contain both the toolset and a `computer_20251124` entry, the earlier version of the computer use tool. Each request carries one or the other.

Sharing a name with a member tool, such as `type` or `wait`, is allowed. The toolset's calls carry `"toolset_name": "computer"`, which sets them apart from a custom tool's.